`BetaManagedAgentsCallerIdentity` identifies the caller that made a request in the beta Claude Managed Agents API for Amazon Bedrock. It is a union of four members covering a person, an IAM role, an IAM user and an AWS account's root user. Anthropic's API reference says to treat a `type` that is not recognized as an unknown caller.

```
BetaManagedAgentsCallerIdentity =
  BetaManagedAgentsPersonActor or
  BetaManagedAgentsRoleActor or
  BetaManagedAgentsIAMUserActor or
  BetaManagedAgentsRootUserActor
```